A developer building an admin dashboard for a podcast transcription service wants a banner that says "your account lacks access" whenever the Claude API turns a request away for that reason. The first draft shows the banner only on HTTP 403, and it misses two kinds of access problem.

The Claude API reports those two under other status codes. A model that the organization cannot use normally returns a 404 `not_found_error`. A beta header value that the organization is not enabled for returns a 400 `invalid_request_error`, with this message:

```
Unexpected value(s) `<value>` for the `anthropic-beta` header.
```

The dashboard should therefore treat a 404 on a model and a 400 on the `anthropic-beta` header as possible access problems alongside 403. They are only possible ones, because a nonexistent model or a nonexistent beta value gets the same response.